**Notion's text blocks and their payloads**

The `paragraph`, `bulleted_list_item`, `numbered_list_item`, `toggle` and `quote` blocks in the Notion API all use one payload shape. The `to_do` and `callout` blocks each extend it with a single field:

```
{rich_text, color, children?}            paragraph, list items, toggle, quote
{rich_text, checked, color, children?}   to_do
{rich_text, icon, color, children?}      callout
```

Nesting list items makes sub-items. A callout's `icon` is either `{emoji}` or `{external:{url}}`. These shapes come from the Notion API reference in the notion-api skill of Anthropic's claude-tag-plugins repository.